**Missing `addBeta` on a Java Models builder after the 2026-10-21 upgrade**

If `addBeta` or `betas` can't be found on a `ModelListParams` or `ModelRetrieveParams` builder in the Claude Java SDK for API version `2026-10-21`, check the import. The versions in `com.anthropic.models.models` lost those builder methods along with the `betas()` accessor. Swap `client.models()` for `client.beta().models()`:

```java
client.beta().models().list(ModelListParams.builder().addBeta(beta).build());
```

For this call, `ModelListParams` has to be imported from the beta package, `com.anthropic.models.beta.models`, where the class names are unchanged.